# Glossary for self-hosted Claude Managed Agents

These terms describe a Claude Managed Agents server that your organization runs itself, as opposed to Anthropic's hosted service.

**`self_hosted` environment.** The kind of environment that sessions use on your server. Cloud environments aren't offered there, and a request to create one gets a `400` error. After you create a `self_hosted` environment, you deploy workers for it.

**Worker.** A component that you deploy for an environment and that polls it for work. The server lets a session begin even when no worker is present. That session then stalls at the first call that needs a worker, and no error is raised. Keep one worker polling every environment.

**MCP tools and web tools.** Two kinds of tools that run without a worker. Neither is usable right after installation, because each stays off until the matching server setting is set up.

**Token issuer.** The party that signs the token for an agent. On a self-hosted server, the issuer is the server itself, and you have it sign a token for each agent. Workload authorization grants signed by Anthropic aren't available.

**Forwarded metadata keys.** Session metadata keys that a server forwards in order to get short-lived gateway tokens. Where a server does this, the keys are fixed once the session exists. Supply them at creation, because an update that adds, changes, or removes one fails with `400`.

**Paused agent.** An agent state that a self-hosted server supports. During the pause, new sessions, messages, and tool confirmations all return `400`. The `status` field of the agent's open sessions (`Status` in C# and Go) holds an object where a string would normally be.